**Claude's Filesystem extension: it's built on @modelcontextprotocol/server-filesystem, correct? Which version?**

Correct. The Filesystem extension listed in the Claude plugin marketplace (claude.com/marketplace/plugins/filesystem) uses that package underneath, and its listing gives the version as v2026.7.4. The package and version, as written there, are:

```
@modelcontextprotocol/server-filesystem v2026.7.4
```

Filesystem is the extension that lets Claude interact with a user's local filesystem and read and write files directly. Its tools, which include `read_file`, `write_file` and `list_directory`, let Claude navigate directories, read file contents, write new files and modify existing ones.